**Q: With the LetsBot connector for Claude, I'd only be seeing my own account's data, correct? And it's OAuth?**

Correct on both points, according to the LetsBot listing in the Claude marketplace. LetsBot is a WhatsApp Business management platform, and its listing states: "Everything is scoped to your account via OAuth; you only ever see your own data." OAuth is the authorization method that ties the connector to your LetsBot account. The word "everything" follows the listing's description of what Claude can read and act on through the connector, namely contacts, conversations, messages, labels, bot settings and campaigns.